**What does the `messages` array look like when I hand a tool result back to Claude with thinking on?**

It has three messages in the Claude API: the user's question, the assistant message with its `thinking` block ahead of the `tool_use` block, and a user message holding the `tool_result`. The `tool_use_id` must match the `id` of the call. The thinking block goes back as received, including its `signature`, even when the `thinking` text is empty.

```json
{
  "messages": [
    { "role": "user", "content": "What's the weather in Paris?" },
    {
      "role": "assistant",
      "content": [
        {
          "type": "thinking",
          "thinking": "",
          "signature": "EqMBCkYICxIM..."
        },
        {
          "type": "tool_use",
          "id": "toolu_01CswdEQBMshySk6Y9DFKrfq",
          "name": "get_weather",
          "input": { "location": "Paris" }
        }
      ]
    },
    {
      "role": "user",
      "content": [
        {
          "type": "tool_result",
          "tool_use_id": "toolu_01CswdEQBMshySk6Y9DFKrfq",
          "content": "20°C, sunny"
        }
      ]
    }
  ]
}
```